**Reference: matching Claude API beta headers to long-conversation features**

Each of the three long-conversation betas that Anthropic announced for the Claude API on September 1, 2026 has its own beta header, the identifier associated with that feature. The table pairs every feature with its setting and its header.

| Feature | Setting | Beta header |
|---|---|---|
| Per-message effort | system message with `output_config.effort` inside `messages` | `mid-conversation-output-config-2026-07-01` |
| Turn-scoped system messages | `clear_at` set to `next_user_message` | `mid-conversation-system-clear-at-2026-08-21` |
| Progress notes from thinking | `thinking.display` set to `updates` | `thinking-display-updates-2026-08-18` |

The header names echo the settings, which makes them easier to tell apart. Per-message effort, which changes effort for later turns, is set through `output_config.effort`, and its header, `mid-conversation-output-config-2026-07-01`, contains the words "output-config." The word "effort" does not appear in that header.

Turn-scoped system messages, which render for the current turn only, depend on `clear_at`. Their header, `mid-conversation-system-clear-at-2026-08-21`, carries "system-clear-at." It shares the prefix `mid-conversation-` with the effort header, so the two can be confused at a glance. The middle words and the date suffix distinguish them.

Progress notes, the short notes that Claude writes between tool calls, use `thinking-display-updates-2026-08-18`. This header spells out both the setting and its value, and it is the only one of the three without the `mid-conversation-` prefix.

No two headers end in the same date: effort ends in `2026-07-01`, turn-scoped messages end in `2026-08-21`, and progress notes end in `2026-08-18`. None of those suffixes matches September 1, 2026, the date of the changelog announcement.